**"Merge cells" and the sort items in Claude Docs tables**

"Merge cells" appears in a Claude Docs table's cell menu, opened with Shift+F10 (Fn+Shift+F10 on a Mac laptop), when more than one cell is selected. "Sort column ascending" and "Sort column descending" sort by the column the cursor is in. Those two items join the menu only when the table meets both conditions: at least two rows below its header row, and no cells merged across rows.